"Do we have to keep a record around for an airline we no longer serve?" The question comes from a developer on a crew-scheduling assistant that serves airlines through Claude under Enterprise Frontier Safeguards (EFS), an Anthropic program that a platform offers to approved customers.

The record in question is the customer's user profile, the object whose `programs.efs` field (`Programs.Efs` in C# and Go) carries the customer's EFS status. A platform that is ending EFS for a customer can delete that user profile. Deletion is one of three offboarding actions, alongside moving the customer's traffic and removing the eligibility mark.

Webhook code should allow for it. On Claude Platform, a handler for `user_profile.program_status_updated` retrieves the profile named in `data.user_profile_id`, and a 404 error on that request means the user profile was deleted.